**Which backend served the model?**

A platform administrator looks after agents that several teams wrote with the TypeScript Agent SDK. The teams reach Claude through different backends, and she has been tagging usage rows by hand from what each team lead tells her.

The tag can come from the usage data itself. `ModelUsage` is the set of per-model statistics returned in result messages, and its optional `provider` field names the API backend that served the model. Values include `firstParty`, `bedrock`, `vertex`, `foundry`, `anthropicAws`, `mantle` and `gateway`. These are examples, and the field is typed as a plain `string`.

```typescript
function backendTag(u: ModelUsage): string {
  return u.provider ?? "unreported";
}
```

`provider` requires Claude Code v2.1.218 or later, so agents still running an earlier version need the fallback branch until their teams upgrade.